`HANDLERS` is the dispatch table in the Claude Cookbook fraud-review agent built on Claude Managed Agents and MongoDB Atlas (published June 22, 2026). It is a Python dict that lives host-side, meaning in the application's own process and not in the agent's sandbox. Each key is the name of a custom data tool, and each value is a function that receives the tool input. Five tools are listed. The sixth custom tool, `escalate`, is absent because it pauses for a human.

```python
HANDLERS = {
    "verify_mandates": _verify_mandates,
    "get_transaction": lambda inp: tool_get_transaction(coll, inp["transaction_id"]),
    "hybrid_search_similar_frauds": _hybrid,
    "detect_fraud_ring": lambda inp: tool_detect_fraud_ring(coll, inp["account_id"]),
    "record_decision": _record,
}
```